**Where do I get the fullest Mythos lineup with adjustable effort, and which clouds should I rule out?**

Rule out Claude Platform on AWS and Microsoft Foundry (hosted on Azure): neither lists any Claude Mythos model for effort, the parameter that controls how many tokens Claude spends on a response.

Three cloud offerings list Claude Mythos 5.2, Claude Mythos 5.1 and Claude Mythos 5 together:

- Claude Models on Google Cloud (Anthropic managed), for both the Messages API and Managed Agents
- Claude Models on Google Cloud (Google managed), for the Messages API
- Microsoft Foundry (hosted on Anthropic), for the Messages API

Amazon Bedrock and Amazon Bedrock (bedrock-runtime) fall in between, with each of their effort lists naming two of those three models.